**I want to try a third-party stdio MCP server with mcpdo, but I don't fully trust it. What's a practical way to contain it?**

Make the stdio command a container. The experimental `mcpdo` client otherwise runs a stdio server with your full user privileges. For example:

```bash
mcpdo connect @sandboxed -- docker run -i --rm --network none -v "$PWD:/work:ro" <server-image>
```

Treat `--network none` and the `-v "$PWD:/work:ro"` mount as a starting point, and adjust the network and mount flags to what the server needs. The `@sandboxed` argument is the connection's name. Leave it out and the connection would be named `docker`. With the name set, later commands look like `mcpdo @sandboxed tools/list`.